`RUNBOOK.md` is a file that accompanies the `zoom-general` skill in the partner-built Zoom plugin, a Claude plugin for planning, building and debugging Zoom integrations that lives in the anthropics/knowledge-work-plugins GitHub repository. The skill lists it under Operations and describes it as a "5-minute preflight and debugging checklist."